# Polls and chat compared in the Zoom Meeting Web SDK

A webinar attendee can respond through a poll or through chat, and each has its own helper object obtained from the SDK `client`. This comparison follows the Meeting SDK webinars reference of the Zoom plugin, a partner-built Claude plugin in the `anthropics/knowledge-work-plugins` repository.

| | Polling | Chat |
|---|---|---|
| Helper object | `client.getPollingClient()` | `client.getChatClient()` |
| Check | `isPollingEnabled()` tells whether polling is available | `getPrivilege()` returns the chat privilege |
| Call that sends input | `submitPollAnswer` | `send` or `sendToAll` |

**The checks.** Polling asks one question, namely whether the feature is available. Chat has four levels, because chat permissions differ in webinars: 1 means no one, 2 means host and panelists only, 3 means everyone publicly, and 4 means everyone publicly and privately.

**The submissions.** A poll answer is structured data. The attendee passes the poll's ID and then an array in which every object links a `questionId` to an `answerIds` array. The IDs below are examples.

```javascript
const pollingClient = client.getPollingClient();
await pollingClient.submitPollAnswer(pollId, [
  { questionId: 'q1', answerIds: ['a1'] }
]);
```

A chat message is a text string, and the method reflects the recipients. With `send`, an attendee writes to all panelists. With `sendToAll`, the message goes to everyone, provided this is allowed.

```javascript
const chatClient = client.getChatClient();
await chatClient.send('Question about pricing', /* to all panelists */);
await chatClient.sendToAll('Hello everyone!');
```

For large webinars, the reference prefers Q&A to chat, on the grounds that Q&A is more organized for large audiences.